data_analyst_agent is one of Anthropic's applied cookbooks for Claude Managed Agents. It builds an agent that takes a CSV file as input and produces a narrative HTML report with charts, using pandas and plotly. The primitives (the platform's building blocks) that it demonstrates are environment `packages`, file mounting, streaming and artifact retrieval. The example bank of the launch-your-agent skill lists it as a good reference for any "analyze my data and report" agent.